Leaders at law firms and legal departments who needed to plan a Claude rollout were the intended readers of a practical deployment guide that Anthropic put together for the legal industry. Anthropic introduced that guide on May 15, 2026, in an article filed under the Claude Cowork product and titled "Deploying Claude across the legal industry."